Someone deciding where a title, subtitle, footer or logo usually sits on a PowerPoint slide can start from four coordinate pairs in EMUs, the measuring unit of PowerPoint OOXML. A title typically goes at X 342583, Y 286603, and a subtitle at X 402591, Y 1767390. The footer lines up with the title at X 342583 but sits at Y 6435334. A logo in the top-right corner is placed at X 10800000, Y 200000. These are described as typical positions in the PowerPoint XML reference of the pitch-deck skill, which the Pitch Agent plugin includes in the anthropics/financial-services repository.